Fast mode in Zoom Scribe, the synchronous `POST /transcribe` call, is recommended in four situations by the Scribe skill of the partner-built Zoom plugin (anthropics/knowledge-work-plugins). The first is a user uploading one file. The second is when latency matters more than throughput, and the third is when file size and duration are manageable. The fourth is building pseudo-streaming, meaning repeated uploads of short microphone chunks from a browser UI.